A data-isolation split in Claude Enterprise creates several organizations, each a boundary around its own members, groups, settings, and data. It applies when regulation or a contract requires one part of the company to be walled off from another part's data. The line between organizations goes where the isolation requirement is, and it is drawn only after the company's compliance owner confirms that an organization boundary satisfies that requirement.